An oral-history archive wants searchable summaries of interviews recorded in a regional dialect. Its developer drafts a checklist for evaluating language models, Claude among them, and strikes out the row "how it splits up text" as trivia.

The row deserves to stay. Splitting text into tokens, the smallest units that a model works with, is called tokenization, and the choice of method can affect three things: the model's performance, its vocabulary size, and its ability to handle out-of-vocabulary words. The third bears directly on dialect spellings, since smaller tokens let a model deal with uncommon or never-before-seen words. Tokenizers also differ within the Claude family. Claude 4.7 and later models and Claude Mythos Preview use a newer one that produces approximately 30 percent more tokens for the same text than earlier models. Token counting with each candidate Claude model gives exact sizes for sample transcripts.